**Q: Several of our apps share the Claude Messages API. When Access Transparency tells us Anthropic viewed something, I'd love to know which app and which conversation it came from. What should we set up ahead of time?**

Log the message ID on every call. Each Messages API response body has an `id` field (`msg_...`). Store that value in your own systems next to your internal metadata, such as the application, end user, or conversation that produced the request.

Access Transparency reports each human view by Anthropic personnel as an `anthropic_access` event on the Compliance API Activity Feed. The event's `resource_details.id` contains that same message ID. When an event arrives, join `resource_details.id` against your logged IDs, and the matching row identifies exactly which request was viewed along with the metadata you saved.